`anthropic_organization_users` is a data source in the Anthropic Terraform provider, whose code is in the GitHub repository anthropics/terraform-provider-anthropic. It returns the users of an Anthropic organization in `items`, a read-only attributes list. The provider is in public beta, and its README warns that there may be breaking changes that require updates to a configuration.

```hcl
data "anthropic_organization_users" "all" {}
```

This block sets no arguments and exposes the organization's users through `items`.